**Q: I'm new to this and setting up my first Managed Agents agent in Terraform. How do I give it skills, and what does each item look like?**

Use the optional `skills` list on the `anthropic_beta_agent` resource from the Anthropic Terraform provider. It declares the skills available to the agent. Each entry can be an `anthropic` block, for an Anthropic skill, or a `custom` block, for a custom skill. The two blocks have the same pair of optional String attributes: `skill_id` says which skill to use, and `version` pins a version of it. This entry adds the Anthropic skill "xlsx" and leaves the version at its default, which is latest:

```terraform
skills = [{ anthropic = { skill_id = "xlsx" } }]
```